**Q: We made a test plugin in our organization and want it gone. How do I delete it with anthropic-sdk-go, and do I get the normal plugin object back?**

Use `client.Beta.Organization.Plugins.Delete`, a beta method of the Anthropic Go SDK. It takes three arguments: a context, the plugin ID as a string, and a body of type `anthropic.BetaOrganizationPluginDeleteParams`. The request it sends is DELETE /v1/organizations/plugins/{plugin_id}.

The result is a different type from the normal plugin object. `New`, `Get` and `Update` on the same service return `*anthropic.BetaPlugin`, whereas `Delete` returns `*anthropic.BetaDeletedPlugin` plus an error.

```go
var body anthropic.BetaOrganizationPluginDeleteParams
deleted, err := client.Beta.Organization.Plugins.Delete(ctx, pluginID, body)
```